Yesterday someone on a sports-statistics chatbot team removed a storage connection that seemed unneeded. Today a teammate setting up a new Claude workspace spots the same entry still listed in the Claude Console and wonders whether she can pick it.

She can't. The entry is a storage destination, a customer-owned bucket used with Enterprise Frontier Safeguards (EFS), which is in beta. Under **Storage destinations** on the Data retention page, with **Organization** selected at the top, it shows **Deleting**. That status means Anthropic is finishing a delete of the storage destination, and the destination can't be used. The meaning is the same for Amazon S3 and Google Cloud Storage. For the new workspace she needs a different destination, such as one showing **Ready**, which has passed **Test setup** and is used by no workspace.